**Creating worktrees with your own code instead of git**

When Claude Code needs a worktree, a TypeScript application on the Claude Agent SDK can make it with a hook callback in place of git. The callback reports the location by putting the path in `hookSpecificOutput.worktreePath`, and the event to register it on is `WorktreeCreate`. Cleanup of workspace resources for a worktree made that way goes in `WorktreeRemove`, which fires as that worktree is being removed. Python has neither event.